**Three Python helpers for Claude's bash tool, compared by what they return**

Applications that implement `bash_20250124` run Claude's requested commands in their own shell session, here an object with `execute_command`, `restart` and `process`. Three small helpers surround it, and each carries one number.

```python
import concurrent.futures
import logging
import os
import signal

logging.basicConfig(level=logging.INFO, format="%(asctime)s %(message)s")


def execute_with_timeout(session, command, timeout=30):
    with concurrent.futures.ThreadPoolExecutor(max_workers=1) as pool:
        future = pool.submit(session.execute_command, command)
        try:
            return future.result(timeout=timeout)
        except concurrent.futures.TimeoutError:
            os.killpg(session.process.pid, signal.SIGKILL)
            session.restart()
            return f"Error: command did not finish within {timeout} seconds"


def execute_and_log(session, command):
    logging.info("command=%r", command)
    output = session.execute_command(command)
    logging.info("output=%r", output[:200])
    return output


def truncate_output(output, max_lines=100):
    lines = output.split("\n")
    if len(lines) > max_lines:
        truncated = "\n".join(lines[:max_lines])
        return f"{truncated}\n\n... Output truncated ({len(lines)} total lines) ..."
    return output
```

| Helper | Number | Return value |
| --- | --- | --- |
| `execute_with_timeout` | 30 seconds by default | The command's output, or the error sentence after the process group is killed and the session restarted |
| `execute_and_log` | 200 characters | The full output; only the log entry is shortened |
| `truncate_output` | 100 lines by default | The original text when it is within the limit, otherwise the leading lines and a notice giving the total |

Two consequences follow from the last column. The 200-character slice does nothing for token limits, so large output still needs `truncate_output` before it goes to Claude.

The timeout helper returns an ordinary string in both outcomes, and it does not build the API payload. When the deadline was missed, the caller must place that message in a `tool_result` inside a `user` message, with the matching `tool_use_id` and `"is_error": true`, so that the call is marked as failed.